When the Summary tab of an eval report follows a format check that never changes, the cause is ordering. The `/claude-api build-eval` tooling picks its headline from the first `kind: "binary"` entry it finds, falling back to the first entry overall, and the lite report, trajectory file and `--verify` follow the same choice. To make the Claude app's real quality measure the headline, place it ahead of the format check. The order is set in the `metrics` list of `.claude/hillclimb/<flow>/_state.json`, where ids and labels are declared.